**Decision guide: choosing a cost control in Claude Enterprise**

According to Anthropic's webinar "Controlling Cost and Maximizing Value: Guidance for Enterprise Admins," two things drive a Claude Enterprise bill: the tokens used and the model doing the work. The controls that the webinar covers can be chosen by what the admin needs to accomplish.

**To cap spending,** use spend limits. Claude Enterprise offers them at three levels: the org, the group and the individual member.

**To be notified about spending,** use threshold alerts. These are available for admins and for members.

**To shape which model does the work,** use model defaults and model access. These two settings concern the model, which is one of the two drivers of the bill.

**To set limits for many members,** use the Admin API, which the webinar presents as the tool for setting member limits at scale.

**To get started quickly with one person,** follow the lightweight setup. Anthropic says a single admin can switch it on the same day, with the aim of keeping spend visible and inside the limits that admin has chosen. It pairs controls with visibility. On the control side are model defaults, spend limits and threshold alerts. On the visibility side are per-teammate spend visibility, Analytics Chat for cost answers in natural language, and the Analytics API for usage and cost reporting.